# Limiting a Claude Tag network rule to certain paths

A Bundle Domain, the allow or block rule of a Claude Tag Bundle, applies to all paths on its hosts unless you narrow it. Narrowing is done with regular expressions in RE2 syntax. Since a match may occur at any position, `/docs` would also fit a path such as `/api/docs`, while the anchored `^/docs(/|$)` fits only `/docs` and what lies below it. These expressions go in `match.path_patterns` of the beta Claude API's Create Bundle Domain request, a field that is null when omitted.

```json
{"hosts": ["example.com"], "path_patterns": ["^/docs(/|$)"]}
```

That object is the request's `match`.